**Briefing: Questions and Answers on HireOtto Marketing Skills**

*Who makes the plugin, and what does it cover?*
HireOtto makes HireOtto Marketing Skills and offers it in the Claude marketplace. Nine marketing skills come with it, and its workflows span Google Ads, LinkedIn Ads, GA4 (Google Analytics 4), Search Console and Google Tag Manager (GTM).

*How is it classified?*
Its marketplace categories are Marketing and APIs. It holds the Verified developer tier, the label for plugins from developers whose identity Anthropic has verified.

*Can it audit a Google Ads account?*
Yes, the `google-ads-account-health` skill performs that audit. The eight areas it covers are account structure, campaign settings, Quality Score, match types, negative keywords, geography, device performance and Search visibility.

*Does any skill implement changes as well as examine data?*
The `gtm-tracking-implementation` skill does. HireOtto describes it as planning and implementing requested tracking changes in Google Tag Manager.

*Under what conditions does that skill work?*
Two conditions appear in HireOtto's description. The tracking changes are ones that were requested, and the work takes place in an explicit unpublished GTM workspace.

*What does it rely on while making a change?*
The skill uses four things: native entity tools, the existing configuration, dependency-aware validation and read-back.

*How do these two skills differ?*
They act on different products with different aims. The account health skill audits how a Google Ads account is structured, configured and performing, while the GTM skill plans tracking changes and carries them out in an unpublished workspace.